`sts:SourceIdentity` is one of four conditions that must hold together for a caller to assume a retained-data role on a customer-held Enterprise Frontier Safeguards (EFS) S3 bucket. The roles are named `anthropic-efs-<role_digest>-` plus `ingest`, `read`, `maintenance`, `media-erasure` or `verify`, and each lists the identities it accepts.

```hcl
StringEquals = {
  "aws:PrincipalOrgID" = local.anthropic_aws_organization_id
  "sts:ExternalId"     = local.external_id
  "sts:SourceIdentity" = each.value.source_identities
}
ArnLike = {
  "aws:PrincipalArn" = local.storage_callers
}
```

`local.storage_callers` matches `anthropic-storage-broker-*` in Anthropic's AWS account. A second trust statement allows `sts:SetSourceIdentity` on the same conditions without the external ID.